Sofia builds storefronts as a freelance front-end developer, and her development container starts from an image that already ships with a JavaScript runtime. She has seen an example configuration that adds the runtime alongside Anthropic's coding tool, and she wonders whether she needs that extra line too.

She can leave it out. If a container already has Node.js installed, Anthropic's claude-code devcontainer feature can be used directly, without adding the Node.js feature. A container based on a Node.js image is one such case, and a container using nvm is another. The claude-code feature, which installs the Claude Code CLI globally, requires Node.js and npm to be available, and a base image that includes Node.js is one of the accepted ways to meet that requirement.

Her devcontainer.json, the configuration file for the container, therefore carries a single entry:

```json
"features": {
    "ghcr.io/anthropics/devcontainer-features/claude-code:1": {}
}
```